Anthropic's check of a customer-owned bucket in Enterprise Frontier Safeguards (beta) runs on two schedules. It runs before a workspace first uses the bucket, and it runs once a day for every bucket that a workspace uses or that shows as **Draining**, the status of a bucket that a workspace used earlier and none uses now. A daily check can be inconclusive. In that case the bucket's status and last-checked time stay the same, even if the bucket has stopped working.